**Switching keys or IAM roles between turns**

A service that starts a conversation under one IAM role on Claude Platform on AWS and signs the next turn as another will find that the turn fails. On the Claude API, changing the organization, workspace, user or service account has that effect too, as does swapping the workspace key (legacy) that opened the conversation. Message threads (beta, `message-threads-2026-08-12`) need one workspace and one set of credentials throughout. The failure is a 404 carrying `thread_not_found`.